"Without Claude, I would have likely had to spend 4x as much time on this grant," said David-Alexandre Jost of the Epilepsy Foundation, who finished the submission in one day. He explained that roughly six months of daily use had given Claude the context of his work on Sage, the Foundation's AI epilepsy assistant, including the way he describes the technical parts and approaches strategy. The grant he was applying for, with Sage as its subject, was AWS Imagine.